**A basic thinking request with the Claude Python SDK**

`client.messages.create` with `thinking={"type": "adaptive"}` sends a Messages API request in which Claude Opus 5.6 can reason before it replies. Adaptive means that Claude fits the amount of reasoning to the request. The loop then prints only blocks whose type is `"text"`, because the first block isn't always the answer. Thinking counts toward `max_tokens`, here 16000.

```python
client = anthropic.Anthropic()

prompt = "A $120 jacket is 25% off. What does it cost?"

response = client.messages.create(
    model="claude-opus-5-6",
    max_tokens=16000,
    thinking={"type": "adaptive"},
    messages=[{"role": "user", "content": prompt}],
)

for block in response.content:
    if block.type == "text":
        print(block.text)
```